Before running a cross-repository search or file lookup from Claude Code against a Sourcegraph instance, a user has two environment variables to set, one for the endpoint and one for the access token:

```
SOURCEGRAPH_ENDPOINT
SOURCEGRAPH_ACCESS_TOKEN
```

Setting this pair comes first, and trying the slash commands and prompts comes second. That order is given in the Claude plugin marketplace instructions for the Sourcegraph plugin.